No agent token from a self-hosted Claude Managed Agents server can be configured to last longer than 15 minutes (`15m`), measured from `iat` to `exp`. The shortest permitted span is one minute (`1m`) more than `limits.mcp_call_timeout`. Left alone, the span is `5m`. It matters because a token that has gone out remains valid up to its `exp`. To pick another duration within those bounds, set `agent_identity.token_lifetime` or its variable `CMA_AGENT_IDENTITY__TOKEN_LIFETIME`.